A consultancy builds customer-support bots for four clients, each on a different Claude product, and each wants to use its own encryption key. The project lead has to work out whom to invite to each setup call.

The feature is customer-managed encryption keys (CMEK), in which Anthropic encrypts certain data at rest with a key the customer holds in its own cloud. The role needed to set it up depends on the product:

- Claude Platform: Organization Admin
- Claude Platform on AWS: Admin
- Claude Models on Google Cloud (Anthropic managed): Claude Admin (`roles/claude.admin`)
- Claude Enterprise: Owner or Primary Owner

For each client, the lead identifies the product and invites someone holding the matching role. Each client must also be an eligible organization and contact its Anthropic account team to have CMEK turned on.